With or without `-v`, `docker compose down --remove-orphans` deletes the containers of the self-hosted Claude Managed Agents Docker Compose stack, which is meant for development only. The flag decides what happens to the database. The plain form keeps the database and the volumes that hold session files, and the `-v` form deletes the database as well.

```bash
docker compose down --remove-orphans     # keeps the database and session volumes
docker compose down --remove-orphans -v  # also deletes the database
```

Anyone who set a custom Compose project name must export it as `COMPOSE_PROJECT_NAME` before using `-v`. Otherwise the data of another stack can be deleted.